An operations lead at a conveyancing business is writing an internal reference of the search tools that staff can reach through Claude. Having covered companies, bankruptcy and contracts, she asks whether anything exists for seeing tasks, checking one or stopping one.

The InfoTrack plugin for Claude lists three task tools and one more tool for client references:

```
list_tasks
get_task
cancel_task
clear_client_reference
```

Going by the names, `list_tasks` lists tasks, `get_task` gets one and `cancel_task` cancels one, while `clear_client_reference` clears a client reference. These four have no group prefix such as `asic_mcp__`, `contract_prep__` or `contract_review__`, so she gives them their own heading. All four appear in the tool list on InfoTrack's Claude marketplace page, claude.com/marketplace/plugins/infotrack.